**Haiku, Fable, Mythos: do any of them think?**

All three families include models that support thinking, the Claude Platform feature that lets Claude work through a problem before it answers. These are the model IDs:

- **Haiku:** `claude-haiku-5-5` and `claude-haiku-4-5-20251001`
- **Fable:** `claude-fable-5-2`, `claude-fable-5-1` and `claude-fable-5`
- **Mythos:** `claude-mythos-5-2`, `claude-mythos-5-1`, `claude-mythos-5` and `claude-mythos-preview`

That makes two Haiku, three Fable and four Mythos models. Supporting thinking doesn't imply that a model lets you switch it off. In the Messages API, `thinking: {"type": "disabled"}` works only on models that accept that value.